Before committing to cheaper background processing, the developer of a hiking-trail app has three doubts. The app uses `claude-sonnet-5-6` today and might switch to `claude-fable-5-2`. The team may also move to Google Cloud. And the developer does not want to depend on something experimental.

The Message Batches API, which processes large volumes of Messages requests asynchronously, answers all three. Every active Claude model supports it, including Claude Sonnet 5.6 and Claude Fable 5.2, so changing between active models does not cost the app its batching.

The feature's status is stable on three platforms: the Claude API, Claude Platform on AWS, and Claude Models on Google Cloud (Anthropic managed). For the Google Cloud move, the Anthropic-managed offering is the one in that list. The developer can build the trail-summary job on batches now and keep the approach on any of the three.